Every round, the product lead for a Claude-based auction listing writer asks what one eval run costs and how much has been spent so far. The status table of the `/claude-api hillclimb` workflow, the run-change-rerun loop for improving an app, answers with `$/run` and `spend`. Both come from the `cost_usd` of each row in `results.jsonl`.

When the full report viewer is on disk, it derives `cost_usd` from each row's `model` and `usage`. Otherwise the figure is computed per row at reporting time from current model prices, with cache writes charged at 1.25× the input price. The price of a cache read differs by model. The loop's state file, `_state.json`, can also carry rates of its own:

```json
"prices": { "my-custom-model": {"in": 2.0, "out": 8.0} }
```